# Instant and Scheduled Zoom Meetings Compared

The rest-api skill of the Zoom plugin, a partner-built Claude plugin in anthropics/knowledge-work-plugins, shows two create-meeting requests side by side. They differ mainly in the numeric `type` field and in how much the JSON body says about time.

| | Instant example | Scheduled example |
|---|---|---|
| `type` | `1` | `2` |
| `topic` | "Quick Team Sync" | "Q1 Planning Meeting" |
| `start_time` | not sent | `2025-03-15T10:00:00Z` |
| `duration` | not sent | `60` |
| `timezone` | not sent | `America/New_York` |
| `agenda` | not sent | "Discuss Q1 goals and milestones" |
| entries in `settings` | three | eight |

An instant meeting starts immediately and has no fixed time, and its example body is short. Beyond `type`, it carries only a `topic` and a `settings` object with `join_before_host`, `waiting_room` and `approval_type`.

A scheduled meeting has a fixed date and time, and its example supplies a timestamp, a duration, a time zone and an agenda. Its `settings` object is longer and mixes value types. Five entries are booleans: `host_video`, `participant_video`, `join_before_host`, `waiting_room` and `mute_upon_entry`. The `approval_type` entry is a number, `auto_recording` is the string `"cloud"`, and `alternative_hosts` is an email address written as a string.

These two kinds are half of the skill's table of meeting types. The other two are recurring: `3` is recurring with no fixed time, which the table describes as PMI meetings, and `8` is recurring with a fixed time, a series with a schedule. The four values are therefore `1`, `2`, `3` and `8`.